**Design note: a catalog tool that reads MCP Registry APIs**

*Goal.* The tool lists Model Context Protocol (MCP) servers from the official service and from third-party services, and it also offers a history view of servers that publishers have withdrawn.

*Choice of spec.* Two OpenAPI specs are relevant. The first defines the "MCP Registry API", a term covering any API that implements it, and it sits at `docs/reference/api/openapi.yaml` in the `modelcontextprotocol/registry` repository on GitHub. The second describes the "Official MCP Registry API", the REST API served at `https://registry.modelcontextprotocol.io`, and it can be downloaded from `https://registry.modelcontextprotocol.io/openapi.yaml`. Because the official API is a superset of the MCP Registry API, the shared client code targets the first spec. Anything found only in the second spec goes into a separate module used solely against the official service.

*Handling withdrawn servers.* The MCP Registry hides servers whose status is `deleted` from its default API listings. That suits the main catalog, which therefore uses default listings. The history view needs those hidden entries, so it retrieves them with `include_deleted=true`.

*Stability.* The MCP Registry is in preview, and breaking changes or data resets may occur before general availability. The client code should be easy to revise when that happens.

*Security findings.* If testing uncovers a vulnerability in the MCP Registry itself, the team reports it by following the MCP community SECURITY.md at `https://github.com/modelcontextprotocol/.github/blob/main/SECURITY.md`.